Memory, Projects, and Instructions for Claude carry context forward in the new Claude experience, which merges Claude Cowork and chat. With memory, Claude uses what it remembers from a user's chats in the tasks it works on. Projects keep files, instructions, and context together for related work, and they work in every conversation. Instructions for Claude hold preferences that apply to every conversation, set in Settings > Your Claude, or Settings > Account in the older Settings layout.